**Managed agents on the Claude Platform**

A managed agent is a sandboxed agent that Anthropic runs for the developer on the Claude Platform. Anthropic runs the agent loop (the cycle in which Claude acts, observes and decides) and reports back through an event stream, which the developer's code consumes. It is the alternative to running one's own loop. The final part of Claude Platform 101 teaches when to choose each approach and builds a managed agent end to end.